**Q: Can I switch models mid-conversation between Claude Fable 5.1 and Claude Fable 5.2 and keep the reasoning in the history?**

Only in one direction. The reasoning travels in thinking blocks, and compatibility is asymmetric. Going forward works: Claude Fable 5.2 (`claude-fable-5-2`) reads the thinking blocks of models released earlier, on the Claude API and, where offered, Google Cloud Vertex AI.

Going backward doesn't. No model released before Claude Fable 5.2 can read its thinking blocks, and that includes its direct predecessor, Claude Fable 5.1 (`claude-fable-5-1`). A conversation that starts on 5.1 and escalates to 5.2 on those platforms has readable thinking blocks, while a fallback from 5.2 to 5.1 hands the older model blocks it cannot read.